**I trusted my top-level projects folder in Claude Code ages ago. Shouldn't that let the marketplace header command in a repo's `.claude/settings.json` run?**

Trust granted to a parent folder doesn't count here. When a marketplace `url` source's `headersHelper`, the command that prints HTTP headers as JSON, is declared in a project's `.claude/settings.json` or `.claude/settings.local.json`, Claude Code runs it only after you accept the workspace trust dialog for that folder itself.

Running a `-p` session or an SDK session in the folder doesn't count as accepting the dialog either. Until the repository's own folder has been trusted through the dialog, the command stays unrun. If you want it to run without asking, declare the marketplace source in user settings or a `--settings` file.